**Design note: picking a Claude model for whole-repository analysis**

Our service sends an entire code repository to the Claude API in one request. Repositories range from a few thousand tokens to about 900,000, so we need to know whether large prompts cost more per token.

*Models with one rate at any length.* Claude 4.6 and later models, apart from Claude Haiku 5.5, offer the whole 1M token context window at standard pricing, and so does Claude Mythos Preview. On Claude Opus 5.6, where base input costs $4 per million tokens, 9,000 uncached input tokens cost $0.036 and 900,000 cost $3.60. The bill grows in proportion to size, with no step at any length. The discounts for prompt caching (reusing already processed prompt content) and for batch processing hold at their standard rates throughout the window.

*The exception.* Claude Haiku 5.5 has two sets of prices, selected by prompt length. When a request's prompt exceeds 100,000 tokens, the higher set applies. The length is the total of every input token in the request, and tokens read from or written to the cache are part of that total. Caching a large repository therefore does not shorten the prompt for this purpose.

*Decision.* Before routing a job, we estimate its input size with Claude's token counting feature. The estimate covers the tools attached to the request as well as the prompt text, and counting works even for models that have no published tool use system prompt size. We send jobs estimated at 100,000 tokens or fewer to Claude Haiku 5.5. Larger jobs go to Claude Opus 5.6, whose per-token rate stays the same across the 1M token window.